Projects in Claude Cowork are dedicated workspaces that group related tasks, and each one holds its own files, context, instructions, and memory. In the classic version of projects, they work the same way in Cowork and in Claude. A new project created in Cowork is saved to the user's Claude account, which makes it available from the user's other devices. One exception applies on Team and Enterprise plans without Chat and Cowork unified (the setting that combines chat and Cowork): a project created from an existing local folder stays on that computer and isn't saved to the account.